Bot and agent sessions on a Claude Code self-hosted runner reach GitHub with the organization's GitHub App installation token, while user sessions rely on the OAuth token stored for their creator. In both cases Anthropic is the party that uses the token. The runner clones, and the session fetches and pushes, through Anthropic, with a short-lived token that belongs to that session. This arrangement is Anthropic-managed git, also known as the Anthropic git proxy. It covers only the sessions that Anthropic serves on runners started with `--use-anthropic-git-proxy`. Self-hosted environments are a public beta for Team and Enterprise plans.